Frequent disagreement with a human on cases that have an obvious verdict shows that a grading model is not ready to guide decisions. The developer of a Claude API eval revises the judge prompt before acting on its scores. Reporting the agreement number also gives a careful owner grounds to believe a taste metric that a model graded. The reference level for this calibration is roughly 90% on clear-cut cases; well under that calls for the revision.